**`--aws-sigv4` in a curl call to Create Agent on Amazon Bedrock**

`--aws-sigv4` is the curl option that signs a Create Agent request (`POST /anthropic/v1/agents`, Claude Managed Agents on Amazon Bedrock, beta) with AWS SigV4. Its value includes the Region and `bedrock`. It is used together with `--user`, which passes the access key ID and secret access key, and the `x-amz-security-token` header, which carries the session token.

```bash
--aws-sigv4 "aws:amz:$AWS_REGION:bedrock" \
--user "$AWS_ACCESS_KEY_ID:$AWS_SECRET_ACCESS_KEY" \
-H "x-amz-security-token: $AWS_SESSION_TOKEN"
```